**Questions and answers on the merchant agent's pricing-promotions skill**

*Where is the skill, and what is it for?*
It is the file `merchant-agent/skills/pricing-promotions/SKILL.md` in Anthropic's `anthropics/commerce-agents` repository. The merchant agent uses it for guardrailed price changes, rate recommendations from demand or sell-through pace, promotions with scope, depth and dates, markdowns for unsold stock or capacity, and the margin preview before staging. Explaining revenue movements and writing promotional copy do not need it.

*When is Claude told to stage without waiting?*
A promotion the operator asked for on named listings is staged in the same turn, meaning it is held for a person's approval. If depth or dates are missing, Claude uses the smallest depth that meets the goal and the nearest window fitting the operator's words, and states both with any reservation, thin stock for example.

*When does the skill have Claude hold back?*
An open-ended or storewide discount is raised as a question, not filled in. A markdown on a slow mover from inventory-operations is staged only if the operator picks it, after Claude has added margin room from pricing context to the units, age and pace and said which way the numbers point.

*What happens to a request past a cap?*
Claude names the cap, proposes a figure inside it in text or as a chip, and stages that figure once it is picked. Testing the over-cap figure by staging it, or substituting the capped figure unasked, would take the operator's choice away.

*What supports a date-bound recommendation?*
Occupancy or sell-through pace for those dates supports it, not a season average. It is given per date range or tier with its driving dates or days-out figure, and unsupported ranges stay untouched.